**The OAuth 5-Minute Preflight Runbook in the Zoom plugin for Claude**

The partner-built Zoom plugin for Claude lives in the anthropics/knowledge-work-plugins GitHub repository and helps plan, build and debug Zoom integrations. Among its files is `partner-built/zoom-plugin/skills/oauth/RUNBOOK.md`, titled the OAuth 5-Minute Preflight Runbook. It is a checklist to run before deep debugging, and its purpose is to catch common Zoom OAuth failures fast.

The runbook explains its own status. The standard entrypoint for an agent skill is `SKILL.md`, which also serves as a navigation convention for larger skill docs. The runbook is a recommended operational convention, and a skill is not required to have one.

Its first check concerns the OAuth flow, meaning the way an app obtains its tokens. Four flows are matched to four situations:

- S2S (server-to-server), with the grant type `account_credentials`, suits backend automation on your own account.
- User OAuth, with the grant type `authorization_code`, is for acting on behalf of users.
- The device flow is for devices that have no browser.
- Client credentials are for chatbot-only scenarios.

A wrong choice here, the runbook warns, causes scope and token errors later.

The last check returns to the same subject from the side of the app. An app that uses `account_credentials` must support the S2S flow. An app that uses `authorization_code` needs both an app configuration and a redirect configuration that support user consent. When authentication appears valid and the Zoom API call still fails, the runbook names three things to verify: the app type, the scope level, and any assumptions about account ownership.